Four tools named `mdk-create`, `mdk-gen`, `mdk-manage` and `mdk-docs` appear together on one plugin listing in the Claude marketplace. That listing is for AI-assisted work on cross-platform mobile apps made with the SAP Mobile Development Kit (MDK), and the plugin that supplies all four tools is the SAP MDK MCP Server.